Keeping a warm-up call and live requests in agreement is easier when both read their reasoning settings from one place. On the Claude API, thinking and effort are rendered into the prompt, so a prompt cache pre-warm (`max_tokens: 0`) for adaptive-thinking traffic needs the same `thinking` and `effort` values as the live calls. In this Python SDK sketch, the two constants hold example values that the live requests would also use.

```python
THINKING = {"type": "adaptive"}
OUTPUT_CONFIG = {"effort": "high"}

client.messages.create(
    model="claude-opus-5-6",
    max_tokens=0,
    thinking=THINKING,
    output_config=OUTPUT_CONFIG,
    system=[{
        "type": "text",
        "text": SYSTEM_PROMPT,
        "cache_control": {"type": "ephemeral"},
    }],
    messages=[{"role": "user", "content": "warmup"}],
)
```